Each `error_code` in the Claude Enterprise Plugins API, found at `error.details.error_code`, comes with one HTTP status:

| `error_code` | Status |
| --- | --- |
| `plugin_name_taken` | 409 |
| `skill_name_taken` | 409 |
| `scan_pending` | 409 |
| `scan_failed` | 400 |
| `cmek_key_disabled` | 400 |
| `cmek_key_network_blocked` | 400 |
| `unsupported_charset` | 400 |
| `sandbox_egress_restricted` | 403 |
| `registration_pending` | 503 |

New codes might be added. When a client meets a code it does not recognize, it should respond as it would to the HTTP status that came with it.